Whether you dictate to the Claude Code CLI by holding a key (hold mode) or by tapping it to start and again to send (tap mode), a single keybinding drives the recording. Out of the box that key is `Space`. Changing it means editing the file `~/.claude/keybindings.json`, and the change applies to both modes because they have no separate bindings. The action to look for is named `voice:pushToTalk`, and it is bound within the `Chat` context.